Clip lengths such as 7, 11 or 13 seconds are valid requests on Seedance 2.0, so nobody needs to round to 5, 10 or 15. Any whole number of seconds between 4 and 15 inclusive works, as does `"auto"`, which leaves the choice to the model; the minimum is 4, not 1. The older Seedance 1.x is limited to two options, 5 seconds or 10 seconds. These limits are stated by the QuickDesign skill in `script-and-duration.md`, which tells Claude to use version 2.0 every time.